Your tool loop has finished, but was the last output valid against the schema you gave Claude? Mismatches are rare, and models later than Claude 5.5 can flag them. The beta tool runner in the Claude SDKs stops looping on such a turn, except when your code modified the messages in it. If you use a JSON output format, a parse error can be raised in place of that exit. To try again, start a fresh runner without the bad turn. The signal to check on the final message is the stop reason `schema_enforcement_failed`.